# Code review: a Claude Approvals policy with one conditional rule

The `.claude/approvals.yml` under review has no `mode: observe` line, so it is enforced:

```yaml
version: 1
locals:
  many: 40
  base:
    paths: ["src/**", "lib/**"]
    verdict: { claude: comments, seats: 2 }
rules:
  - purpose: "Large changes take three people."
    use: ["@base"]
    paths: ["src/**"]
    if: "pr/files_changed > @many"
    verdict: { seats: 3 }
```

**The local in the condition is written correctly.** Within a condition, `@many` goes unquoted. The quoted `"@name"` form is for the whole value of `paths`, a people list, `seats`, `verdict`, or `override`, and for one item of `paths`, a people list, or `seats`.

**The partial `verdict` works.** The `use` key copies `verdict`, `override`, `if`, `paths`, `reuse`, `advisory`, and `findings`. Values on the rule replace copied ones key by key inside `verdict`, `findings`, and a `reuse` map, so `seats` becomes 3 and `claude: comments` survives.

**`paths` loses `lib/**`.** Keys other than those three are replaced whole. The rule's own list discards the copied one, and nothing covers `lib/`.

**Small pull requests will fail.** A rule covers a file when it matches, is in `enforce` mode, and has a `verdict`, regardless of how `if` turns out, unless the condition excludes the repository's visibility. This rule therefore covers `src/app.go` even in a three-file change. Its condition is false there, no other rule covers the file, and the file isn't a protected file (one that controls how reviews work). The check fails with a title such as **No rule applies to "src/app.go"**.

**Requested change.** Add a root rule without `if` that reaches every path, as the starter policy's first rule does:

```yaml
  - purpose: "Everything takes two people."
    paths: ["**"]
    verdict: { claude: comments, seats: 2 }
```